**Q: For cost tracking on Claude's beta Messages API, I plan to rely on `output_tokens` and treat `output_tokens_details` as informational. Is that the right reading?**

Yes. In the usage object `BetaMessageDeltaUsage`, `output_tokens` remains the inclusive, authoritative total used for billing. The `output_tokens_details` field, typed as `BetaOutputTokensDetails` or null, is a breakdown of output tokens by category. It is a read-only decomposition provided for observability.

One thing it can show is how many of the billed output tokens were spent on internal reasoning, which may have been summarized before being returned to you. Those reasoning tokens are already part of the inclusive `output_tokens` total, so they should not be added to it. The field is nullable, so tracking code should allow for a null value.